**We're building an internal dashboard for Zoom usage and spend. Which report endpoints cover that?**

Five Zoom Meetings API reports fit, going by the endpoint inventory in the Zoom plugin for Claude (anthropics/knowledge-work-plugins). On the usage side, `GET /report/daily` returns the daily usage report (`reportDaily`), `GET /report/cloud_recording` returns the cloud recording usage report (`reportCloudRecording`), and `GET /report/telephone` returns telephone reports (`reportTelephone`). For billing, `GET /report/billing` gets billing reports (`getBillingReport`), while `GET /report/billing/invoices` gets billing invoice reports (`getBillingInvoicesReports`). Scopes are defined per operation, so check each operation's Zoom API Hub page for the exact scope names before you implement the calls.